**Does the legal plugin in knowledge-work-plugins ship with Dropbox or Google Drive for documents?**

Neither is an included server. For cloud storage, the category that its files call `~~cloud storage`, the Legal Productivity Plugin in Anthropic's knowledge-work-plugins repository includes two MCP servers: Box and Egnyte. Dropbox and Google Drive are listed as other options for the category, together with SharePoint. That gives five named products in total, two included (Box, Egnyte) and three offered as alternatives (Dropbox, SharePoint, Google Drive). The placeholder stands for whichever storage provider the user connects through an MCP server.